The Batches API, part of the Claude API, rejects the `fallbacks` parameter. That parameter is the beta opt-in for server-side refusal fallback, in which the API re-runs a declined request on a fallback model inside the same call. Including `fallbacks` is the recommended default for `claude-fable-5-2` code that calls `client.beta.messages.create` in the TypeScript SDK, but requests submitted as a batch must leave it out.